**Letting a managed agent call GitHub directly**

An agent in Claude Managed Agents can call a public SaaS API such as GitHub without routing each call through your application, provided the service is exposed as a Model Context Protocol (MCP) server. Two arguments of the Python SDK's `client.beta.agents.create` make the connection. The first, `mcp_servers`, declares the server with a type, a name and a URL. The second, `tools`, holds an `mcp_toolset` entry that repeats the same name in `mcp_server_name`. A service reachable only inside your own network needs a custom tool instead.

```python
from anthropic import Anthropic

client = Anthropic()
servers = [{"type": "url", "name": "github", "url": "https://api.githubcopilot.com/mcp/"}]
toolsets = [{
    "type": "mcp_toolset",
    "mcp_server_name": "github",
    "default_config": {"enabled": True, "permission_policy": {"type": "always_allow"}},
}]
agent = client.beta.agents.create(
    name="github-agent",
    model="claude-sonnet-5-5",
    system="You navigate GitHub repositories.",
    mcp_servers=servers,
    tools=toolsets,
)
```